Two separate calls power a wine shop's restocking agent: a cheap model does the legwork, and hand-written glue code forwards its transcript to a stronger model for a plan. The developer wants to delete the glue, and the pull request template asks how the replacement handles data.

The replacement is the advisor tool, a beta feature in which a faster executor model consults a higher-intelligence advisor model mid-generation. It is added to `tools` in a Messages API request with type `advisor_20260301`.

The template needs two answers for `/v1/messages` with the `advisor` tool. Zero data retention: eligible, with restrictions for Covered Models. HIPAA: not eligible. Covered Models, such as Claude Opus 5.6, require 30-day data retention unless the organization qualifies to use them with zero data retention, and that requirement also applies when the Covered Model is the advisor.